**Q: Anything for assessments in the Collibra Claude plugin?**

There are three assessment tools. The tool list for Collibra's MCP server, as shown on its plugin page in the Claude marketplace, includes:

```
create_assessment
edit_assessment
get_assessment
```

Their names cover creating, editing and getting an assessment. They are 3 of the 24 tools listed for the server, which connects AI assistants to an organization's enterprise data intelligence platform. They are separate from the similarly named asset tools `create_asset`, `edit_asset` and `get_asset_details`, which appear in the same list.